An HTTP MCP server named `my-api` won't load in Claude Code if the allowlist names nothing but commands, since it has no name entry to match:

```json
{
  "allowedMcpServers": [
    { "serverCommand": ["npx", "-y", "@modelcontextprotocol/server-filesystem", "."] }
  ]
}
```

The reverse also holds. Every stdio server is turned away by an allowlist made up solely of URL patterns, for lack of any command or name entry. Both results come from `allowedMcpServers` holding only `serverCommand` or only `serverUrl` entries, and neither touches servers exempt from the allowlist check.